During a long conversation with Claude about a grant application, a community garden coordinator keeps mentioning things he must do: request a soil report, call the council, update the volunteer rota. He usually forgets half of these by the time the chat ends, and his plan for the day goes stale by lunchtime.

The Taskaid connector in the Claude marketplace addresses both problems. Taskaid is a personal workspace for task management and day planning. With it connected, Claude can capture tasks as they come up in the conversation. Later, Claude can find those tasks and update them. It can also keep the plan for the day current, so the coordinator's schedule reflects what he has added or finished since the morning.